The side-channel metric menu in a Claude app eval lists what the runner can record per case besides output quality: output length, tool-call count, refusals, `max_tokens` hits, format adherence for structured output, cost and latency. The app's owner picks from it according to what matters for the product flow under evaluation. Hard product ceilings are part of that decision, for example a rule that the app "must answer in under 10 s".